A fitness-chain developer wrote a one-off reporting script in January and assumed its Claude credential would lapse after a few months. She also plans to remove a second credential tonight and move the job that uses it "sometime this week". Neither plan matches how Compliance API keys behave.

Compliance Access Keys (`sk-ant-api01-...`) do not expire on their own. The January key stays usable until someone deletes it in the **Keys** section of the claude.ai API settings page (**API** under **Organization settings**).

Deletion has no grace period. It takes effect on the next request, for a Compliance Access Key and equally for a Console Admin API key (`sk-ant-admin01-...`), which is removed on the Claude Console's Admin keys page. Deleting the second key tonight would break its job at the next call. She should move the job to a replacement key, verify it, and delete the old key last.